**I figured a DELETE call would come back with an empty body. What does the Compliance API actually return when a Claude project is deleted successfully?**

You get a JSON body. A successful `DELETE /v1/compliance/apps/projects/{project_id}` on Anthropic's Compliance API returns HTTP 200 with a response of this form, where the first two values are placeholders:

```json
{
  "id": "id",
  "claude_project_id": "claude_project_id",
  "type": "claude_project_deleted"
}
```

Here `claude_project_id` is the ID of the deleted Claude project. The `id` field repeats that value and is deprecated in favor of `claude_project_id`. The optional `type` field is a constant string, `"claude_project_deleted"`, that confirms the deletion. A project that still has attached chats produces a 409 rather than this 200 response.